**`Agent` without parentheses in the `tools` field**

In a Claude Code agent file, a bare `Agent` entry in `tools` lets the agent spawn any subagent, with no restriction on type. The Agent tool is how an agent starts subagents, the helpers that work in their own context windows.

```yaml
tools: Agent, Read, Bash
```

Leaving `Agent` out of the `tools` list has the opposite effect. The agent then can't use the Agent tool to spawn Claude Code's built-in subagents or your custom ones.